**Who secures Cowork data on members' computers**

The organization itself is responsible for protecting and removing the Cowork task data kept on its members' macOS and Windows computers, and managing it is an ongoing task for the IT or security administrator in a HIPAA-ready organization. The data is there because local sessions in Claude Desktop write it to the computer where the member works. This way of running Cowork, as opposed to sessions in the cloud, is called Cowork (local mode).